**I have a browser running in my backend. How does Claude get control of it?**

*I figured I'd write a JSON schema for every click and scroll, or hunt down some beta flag.*

Neither is needed. The Claude API has a browser use tool, a client-side tool that lets Claude drive a browser your own application runs. Declare it with one entry in `tools`:

```json
{"type": "browser_toolset_20260801"}
```

The entry has no `name`, and the request needs no beta header. Claude then calls member tools such as `navigate`, `read_page` and `left_click`, and your application executes them. It runs on Claude Opus 4.8 and later, Sonnet 5 and later, Haiku 5.5, and Fable and Mythos models, and it isn't available in Managed Agents.